**The runbook line that should stay**

The first runbook for a library cataloging tool listed one knock-on effect of switching to the team's own encryption key. The team then dropped the key idea and decided only to stop Anthropic's staff from reviewing flagged cases. The developer is about to delete the knock-on line as obsolete.

That line concerns Access Transparency, and it still applies. On Claude Platform, Enterprise Data Controls has two options for Anthropic-managed storage: using a customer-managed key (one held in the organization's own key management service) and turning off Anthropic Human Review. Either option can turn on Access Transparency, so it isn't tied to the key alone.

The developer keeps the line and moves it under the review change. Enterprise Data Controls itself comes from accepting the terms shared with Enterprise Frontier Safeguards (EFS), which is in beta.